# How to Implement Guest Mode with the Zoom Apps SDK

Guest mode lets a Zoom App ask unauthorized participants for authorization progressively. These steps follow the guest mode example in the Zoom plugin for Claude.

**1. Configure the SDK.** Import `zoomSdk` from `@zoom/appssdk` and declare four capabilities before checking the user's state.

```javascript
import zoomSdk from '@zoom/appssdk';

await zoomSdk.config({
  capabilities: ['getUserContext', 'authorize', 'promptAuthorize', 'onAuthorized'],
  version: '0.16'
});
```

**2. Detect the state.** Call `getUserContext()` and branch on `user.status`. A status of `'authorized'` gets the full app, `'authenticated'` gets a limited app plus an authorize button, and any other value gets a guest view plus that button. The `show...` functions are the app's own UI code.

```javascript
const user = await zoomSdk.getUserContext();

if (user.status === 'authorized') {
  showFullApp();
} else if (user.status === 'authenticated') {
  showLimitedApp();
  showAuthorizeButton();
} else {
  showGuestView();
  showAuthorizeButton();
}
```

**3. Prompt on click.** Call `promptAuthorize()` from the button's click handler, inside try/catch so that a failed prompt is logged.

```javascript
document.getElementById('authorize-btn').addEventListener('click', async () => {
  try {
    await zoomSdk.promptAuthorize();
  } catch (e) {
    console.error('Authorization prompt failed:', e);
  }
});
```

**4. Complete the exchange.** Listen for `onAuthorized`, which signals successful authorization and carries `code` and `state`. POST both as JSON to your own backend, which exchanges the code for tokens, and then upgrade the UI to full access. The example's sample route is `/api/auth/token`.

```javascript
zoomSdk.addEventListener('onAuthorized', async (event) => {
  const { code, state } = event;

  await fetch('/api/auth/token', {
    method: 'POST',
    headers: { 'Content-Type': 'application/json' },
    body: JSON.stringify({ code, state })
  });

  showFullApp();
});
```